**Q: Topics covered by the plugin-dev plugin-structure skill?**

There are six, according to the skill's README in anthropics/claude-plugins-official. The plugin-structure skill, part of the plugin-dev toolkit for building Claude Code plugins, provides detailed knowledge about:

- plugin directory structure and organization
- configuration of `plugin.json`, the plugin manifest
- organization of components, meaning commands, agents, skills and hooks
- auto-discovery mechanisms
- portable path references with `${CLAUDE_PLUGIN_ROOT}`
- file naming conventions

So a question about where an agent belongs in a plugin, how to name a file, or how to configure the manifest falls within the scope of this skill.